**Q: So I'm reading through Anthropic's old re:Invent coding agent demo, and I'm curious what the agent does when the frontend and backend each seem fine but won't work together. Any checklist for that?**

There is one, under "Integration Issues" in the Debugging Guide of the archived `anthropics/riv2025-long-horizon-coding-agent-demo` repository. It covers two symptoms.

If the frontend can't reach the backend, the guide advises checking the CORS configuration, verifying the frontend and backend ports (written in the guide as the placeholders `<frontend_port>` and `<backend_port>`), testing the endpoint with curl first, and reading the exact error in the Network tab.

If data is not displaying, the advice is to log the API response in the frontend, check that the data structure matches expectations, and verify that async operations complete.